**Q: First week with Claude's async tools, so bear with me. My `user` message says "The build finished, see below" and then has the late tool result. The Messages API refuses it. Do I have to delete my sentence?**

No, it can stay if it changes places. The refusal, `` `tool_result` blocks must come before other content ``, is raised because text precedes a late result, which is a `tool_result` you send for an async call after first answering it with a running result. Since both blocks share one `user` message, swap them:

```text
Before: [text "The build finished, see below", tool_result]
After:  [tool_result, text "The build finished, see above"]
```

If the message carries several `tool_result` blocks, move all of them ahead of the text, not only the first.